To track token usage while reading events from a streamed Claude Messages API response, or to learn the `stop_reason` such as `end_turn`, watch for the event that delivers message-level updates. Its type is `message_delta`. The TypeScript SDK loop below logs that event, usage and stop reason included, from a `stream` opened with `client.messages.stream({...})`.

```typescript
for await (const event of stream) {
  if (event.type === "message_delta") {
    console.log(event); // includes stop_reason and usage
  }
}
```